`client.beta.vaults.credentials.mcpOAuthValidate` validates an MCP OAuth credential held in a beta Managed Agents vault. In the Anthropic TypeScript SDK it takes `credentialID` as its first argument, followed by an object of request parameters. It calls `POST /v1/vaults/{vault_id}/credentials/{credential_id}/mcp_oauth_validate`, and its return type is `BetaManagedAgentsCredentialValidation` rather than the credential object.

```
client.beta.vaults.credentials.mcpOAuthValidate(credentialID, { ...params }) -> BetaManagedAgentsCredentialValidation
```